**The eligibility check and the retention each end customer gets**

The eligibility check decides which of your customers ("end customers") can receive zero data retention (ZDR) from your Claude Platform product. Only certain models fall under it. For those models, an end customer who isn't eligible has to be served with standard data retention. Finish the check before offering an end customer ZDR on a covered model, unless Anthropic gave you a later date for a specific model, in which case that model's steps are due by that date.